**Enabling Claude Code's plain-text interface through the environment**

People who use a screen reader can opt in to plain-text rendering in Claude Code through an environment variable, without passing a command-line flag or editing their settings. Doing so switches on screen reader mode, which lets them follow Claude's work with no terminal layout in the way. The value to assign is `1`, and the variable is named `CLAUDE_AX_SCREEN_READER`:

```
CLAUDE_AX_SCREEN_READER=1
```